An identical defect can be critical or minor depending on its location. Placed in a handler that an attacker with no authentication triggers by sending one unsolicited message, it is critical; placed in code open only to an authenticated peer deep inside an established session, it is minor. This view, that position matters more to a bug's consequence than the bug does, is the reasoning behind the Early Reachability Audit, stage 2 of the attack-surface-analysis skill in Anthropic's Claude Security plugin.